An analyst at an insurance company built her own Plugin, and her latest change broke it. She asks Daniel, the administrator of their Claude Enterprise organization, to put the previous version back with the same script he uses for company Plugins. His request returns HTTP 403.

The script calls the Update Plugin endpoint of the Plugins API, `POST /v1/organizations/plugins/{plugin_id}`, which changes the served version only for organization-owned Plugins. A member-owned Plugin such as the analyst's cannot be updated there, and the attempt is answered with a 403. That holds even though Daniel's Admin API key has the `write:plugins` scope that the endpoint requires.

He can keep using the endpoint for Plugins that the organization owns, whose Plugin object shows `"owner": {"type": "organization"}`.